How much room should a report give to working out what a stock is worth? A research director planning page budgets for a new logistics name can look at the layout in Anthropic's initiating-coverage skill, part of the equity-research plugin in the anthropics/financial-services repository. The skill's Task 5 (Report Assembly) reference places Valuation Analysis on pages 31-40 of the initiation report and sets a Valuation Methodology section of 800-1,200 words. It lists word ranges for the parts:

- DCF (discounted cash flow) Analysis: 300-400 words
- Comparable Companies: 300-400 words
- Precedent Transactions: 200-300 words, only if applicable
- Valuation Reconciliation: 200-300 words
- Price Target & Recommendation: 300-500 words

If precedent deals do not apply to the logistics company, that part can be left out, since it is the only one marked conditional.